A Bundle update request in the Anthropic Python SDK replaces the instructions of a Claude Tag Bundle, the named set of access that Claude uses in Slack. It takes the Bundle's `capp_` ID and the new text, and returns the Bundle:

```python
client = anthropic.Anthropic()

bundle = client.beta.organization.claude_tag.bundles.update(
    "capp_011CZkZjLP1cWxj5EtMmdgbq",
    instructions="Look for an open issue before you file one.",
)

print(bundle.instructions)
```

The text has to follow the rules for Bundle instructions, and it reaches only sessions that start after the update. The Claude Tag API is a beta for Claude Enterprise organizations only.